**Remote Control, computer access, Dispatch and sharing links under the HIPAA configuration**

Claude Code Remote Control continues a local session from a phone or browser. Computer access lets sessions and scheduled tasks that run in the cloud use a linked computer's files, apps and browser. Dispatch is the Cowork agent that runs tasks in the background. None of these three, and no session sharing links, are available while a Claude Enterprise organization has the HIPAA configuration applied. That organization setting brings local Claude Code and Cowork sessions under Anthropic's Business Associate Agreement (BAA).